**The retryable failures of the Claude API**

Three kinds of failure are worth a second attempt when calling the Claude API: a rate-limit response (HTTP 429), a server-side response (status 500 or higher), and a network failure that occurs before any response arrives. The other 4xx statuses form the non-retryable group.

For a 429, the Anthropic Python, TypeScript and Ruby SDKs raise `RateLimitError`. Java and PHP name the class `RateLimitException`, and C# names it `AnthropicRateLimitException`. The usual reaction is to back off and retry. One exception applies: a 429 caused by a monthly spend cap is not retryable.

Statuses from 500 upward share a single class per SDK, which therefore covers both a 500 (`api_error`) and a 529 (`overloaded_error`). That class is `InternalServerError` in Python, TypeScript and Ruby, `InternalServerException` in Java and PHP, and `Anthropic5xxException` in C#.

A network failure has no HTTP status, so it has a class of its own. Python, TypeScript and Ruby call it `APIConnectionError`, and PHP calls it `APIConnectionException`. Java uses `AnthropicIoException` and C# uses `AnthropicIOException`, two names that differ only in whether the "o" is a capital.

These classes exist so that code can sort failures by type. A handler should test the exception class and should never match on the text of an error message. Clauses run from the most specific subclass to the base class, with a separate clause for each category that is treated differently. A single broad catch-all discards the distinction between a failure that may pass and a request that will be rejected again.

The SDKs already retry 429 and 5xx responses automatically, and `max_retries` customizes that behavior.